A school principal has agreed to write a proposal for a new timetable together with Claude and wants to prepare for the opening questions. The doc-coauthoring skill in Anthropic's anthropics/skills repository begins its first stage, Context Gathering, by having Claude ask for meta-context, meaning information about the document itself. There are five questions:

1. What type of document is this? (e.g., technical spec, decision doc, proposal)
2. Who's the primary audience?
3. What's the desired impact when someone reads this?
4. Is there a template or specific format to follow?
5. Any other constraints or context to know?

Polished answers aren't required. The skill tells Claude to inform her that she can reply in shorthand or dump information however works best for her, so a few quick notes per question will do.